A task ID in Model Context Protocol (MCP) proposal SEP-1686 (Tasks, created 2025-10-20) identifies a task, the state machine that wraps a request for later polling. The requestor sending the request generates it. It MUST be a string and SHOULD be unique across all tasks controlled by the receiver, the party handling the request. A receiver that finds a task ID in `_meta` MAY validate that the ID is not already associated with one of its tasks.

```json
"_meta": {
  "modelcontextprotocol.io/task": {
    "taskId": "786512e2-9e0d-44bd-8f29-789f320fe840"
  }
}
```

SEP-1686 is a historical record of the experimental tasks feature in the `2025-11-25` specification.